**Limits of the send-to-user tool and the recommended wait-answer text**

Two measures help an application that uses async tools on the Claude Messages API receive Claude's reply or report. One is a tool that sends the user a message, such as `send_to_user`. The other is the text that Anthropic recommends putting in the answer to a `wait` call, the call Claude makes to pause until a late result arrives. Both raise the likelihood of getting the report, and neither guarantees it: Claude can still write text and then call `wait`. On Claude Fable 5, the recommended text helps less than on the other models.